The video in "Putting It All Together", a lesson of Claude Academy's AI Fluency for Creative Work course, demonstrates the course's full analytical flow through a single case: one illustrator's work and workflows. Over 12 minutes, it shows the move from articulating a practice, to analyzing the work using the lenses, to applying Delegation and Diligence, with different outcomes for different pieces of work.